NexCode is the in-house AI development platform in which T-Mobile engineers use Claude to move from requirements and designs to working software. According to Anthropic's December 17, 2026 article, engineers using NexCode accelerated screen and analytics development by 3x. In practical terms, work that previously took about three days took about one.